# Design note: retry policy for a Claude Tag API client

**Scope.** This note sets retry behavior for a client of the Claude Tag API (beta, Claude Enterprise organizations only). A Bundle here is a Claude Tag Bundle, which has repositories, plugins, credentials and domain entries.

**`429`.** The client waits for the number of seconds given in `retry-after`, then resends. The status means that the organization exceeded one of the Claude Tag API rate limits, or that Slack limited the channel lookup of a setup request.

**`503` and `500`.** A `503` is usually temporary. A `500` is an internal error and gets the same handling. The client resends the unchanged request with exponential backoff and caps the number of attempts. Two groups are excluded from this automatic resend: requests that create a Bundle, and requests for a Bundle's repositories or plugins.

**Interpreting what follows a `503`.** The response doesn't reveal whether a change was stored, so the client allows for both outcomes.

| Request | What to expect |
| --- | --- |
| Channel setup | The `503` has no error code, and the channel might already be set up. |
| Add a credential | `credential_already_exists` on the resend if the first request was stored |
| Add a domain entry | `domain_already_exists` on the resend if the first request was stored |
| `DELETE` | A `404` on the resend means that the resource is already gone. For a credential, first check that its ID didn't change. |

**`409` without an error code.** Something else changed or removed the resource while the request ran. The client reads the resource again and resends the change only if it's still needed. This status doesn't cover every overlap: a change that finishes between the client's read and its write produces no `409`.